A construction company's counsel is gathering papers before setting Claude up for her caseload and asks the risk manager what coverage details to send over. The insurance profile question in the litigation-legal plugin (GitHub repository anthropics/claude-for-legal) gives the list. It comes in Pillar 1 (Risk calibration) of the in-house path of the `/cold-start-interview` skill, among the questions asked when no risk-calibration document is shared, and is estimated at 1–2 minutes. It captures:

- lines in force: D&O (directors and officers), EPL (employment practices liability), Cyber, GL/E&O (general liability, errors and omissions)
- carriers
- limits
- retentions
- tendering protocol

Coverage belongs in the profile because the skill frames defense-side risk calibration around exposure, reserves (in-house only), settlement authority and insurance coverage, with exposure tendered to insurance where applicable.